AHT stands for average handle time, one of the business-impact metrics for a Claude customer support chatbot. It is the average time that the chatbot takes to resolve an inquiry. Unlike deflection rate or customer satisfaction score, AHT comes with no fixed numeric target, because it varies widely with the complexity of the issues that customers raise. The general aim is relative: the chatbot's AHT should be lower than that of human agents.